Claude on claude.ai reads the whole chat each time, which lets one ongoing conversation keep track of work done earlier in it. There is an exception for length: if the chat gets very long, Claude works from a summary of the earlier parts. Claude Academy's AI Fluency for Scientists (beta) course relies on this behavior by having learners use one chat for most of the course.